`Model`, `System` and `Tools` are settings of the agent object in Claude Managed Agents; in the Anthropic Go SDK they are fields of `anthropic.BetaAgentNewParams`, passed to `client.Beta.Agents.New`. They choose the model, the system prompt and the tool set. A session can replace these values by giving its `agent` parameter in the `agent_with_overrides` form. Such an override applies to that session only, and the session still needs an agent that already exists.